**I'm adding skills support to my MCP client, and a colleague is doing the server side. Is there a test suite we can both look at, or are there only server tests?**

Both sides are covered. SEP-2640, the Model Context Protocol (MCP) Skills Extension created on 2026-04-23, points to conformance tests that include client scenarios and server scenarios. They are in pull request conformance#330, at https://github.com/modelcontextprotocol/conformance/pull/330.

That pull request also carries the SEP traceability file, named `sep-2640.yaml`. You would look at the client scenarios and your colleague at the server scenarios. SEP-2640 is Final and preserved as a historical record, so check the current MCP specification and its changelog for the authoritative requirements while you build.